Noise of ±7 points is too much for an eval where only 4 points separate the Claude API baseline from the ceiling, even if the team would only ship on a larger gain. It is also too much when 30 points remain but the team wants to act on a 3-point improvement. Exceeding just one of the two limits makes the eval too noisy for the decision. The ±7 figure is the noise floor, and the gap between ceiling and baseline score is called headroom.